No more than three tasks are left when the forward proxy for an MCP tunnel in Claude Enterprise passes TLS through without intercepting it: setting the proxy's address, configuring the proxy, and continuing the deployment. A longer list, made up of a container registry, Docker, a chosen certificate option, cosign in version 3 or later, and the proxy's root certificate authority (CA) certificate as supplied by the network team, applies only if you build images for TLS interception.